**We're on Claude Platform on AWS. Do I still point at api.anthropic.com to list memory versions?**

Use the AWS host instead. On Claude Platform on AWS, the beta List Memory Versions endpoint, which returns a memory store's version history, lives here:

```
https://aws-external-anthropic.$AWS_REGION.api.aws/v1/memory_stores/$MEMORY_STORE_ID/memory_versions
```

Your AWS region is part of the host name, between `aws-external-anthropic.` and `.api.aws`, so `$AWS_REGION` must be set before you make the call. Everything after the host matches the Claude API path: `/v1/memory_stores/`, then the store's `memstore_...` ID, then `/memory_versions`. The method is GET, and the request is signed with AWS SigV4.